**An unreadable admin policy still blocks HKCU in Claude Code**

A broken administrator policy doesn't hand control to the HKCU registry, which users can write to. Claude Code keeps HKCU unselected when a managed settings file or `managed-settings.d` directory exists yet can't be read, when an HKLM value is too large to read, or, outside WSL, when Windows denies access to an HKLM value. The same holds when a higher document gives any policy key a non-`null` value, readable or not. In each of these situations the admin document counts as present.